**Every ID reference ends up pinned**

No reference by ID in a Claude Managed Agents (beta) `predefined_agents` list keeps tracking the newest revision. A plain string such as `"agent_01J8XkN5uT3vHpLqRfWdY2"`, short for `{"type": "agent", "id": agent.id}`, resolves to whatever is latest when the agent holding the list is created or when an update includes the list. To pick the revision yourself instead of accepting that one, add the `version` field: `{"type": "agent", "id": agent.id, "version": agent.version}`. On Amazon Bedrock the `multiagent_20261001` type that holds these lists is not supported.